**Q: I've got a huge pile of support messages to sort into categories and I honestly just need something fast and cheap. Which Claude model would you pick?**

Pick Claude Haiku 5.5, model ID `claude-haiku-5-5` on the Claude API. It is the choice when the requirement is "fast" or "cheap", and it suits high-volume, latency-sensitive work such as classification, routing and extraction. The same ID is what plain "Haiku", "newest haiku" and "latest haiku" mean. Claude Haiku 5.5 costs $0.10 / $0.50 per million tokens (input / output) when the prompt is 100K tokens or fewer, and $0.50 / $2.50 above that.